After spending a quarter of an hour signing in and authorizing, the owner of an appliance repair shop wants evidence that the effort was worth it. A message that only says "connected" tells him little.

The `smb-onboard` skill in Anthropic's Small Business plugin has an example file whose Branch C deals with tools connected through Zapier. One of its pass criteria is that Claude proves value immediately, by pulling real work orders right after the connection completes.

The sample transcript plays this out with a fictional HVAC owner. Claude announces, "ServiceTrade is connected. Let me pull your open work orders right now," and runs the `business-pulse` skill. It reports twelve open work orders, three of them unassigned, and asks whether she wants those flagged every morning. This comes before the second tool is connected and before the remaining setup questions.